**Limiting the hosts that shell commands reach in Code sessions**

To control which hosts shell commands can contact from a Code session (embedded Claude Code) in Claude Desktop on third-party (3P), an administrator supplies a list of hosts. Web Fetch to other hosts isn't blocked by that list, and the list binds shell commands only where the sandbox runs, which excludes Windows devices among others. The key name depends on the deployment. A Claude apps gateway, or any Claude Desktop release older than 19.28495.0, takes the earlier name `coworkEgressAllowedHosts`. Everywhere else the list goes in `allowedEgressHosts`.